Permission policies are the Claude Managed Agents mechanism for putting a human in the approval path of an agent's tool calls. Their scope includes all three kinds of tools that an agent can have: built-in, MCP and custom. For each call, the settings determine one of three treatments. The call is allowed, it waits for your approval, or the server checks it. Human sign-off corresponds to the second treatment.